Lena maintains a Python MCP server for a small museum. Colleagues keep sending Claude the same tour request, changing only the gallery and the date, and she wants them to stop retyping it.

She can add a prompt, which is a saved message that an MCP server offers and that Claude Code and the Claude app list in a menu. With the MCP Python SDK this takes three steps: write a function that returns the message people would otherwise type, give it a parameter for each part that changes, and put `@mcp.prompt()` on the line above it.

```python
@mcp.prompt()
def plan_tour(gallery: str, day: str) -> str:
    """Plan a tour. Give the gallery like east-wing and the day like 2027-03-01."""
    return f"Plan a 45-minute tour of the {gallery} gallery on {day}."
```

The gallery and the date vary, so each one gets its own parameter.